**Questions and answers: correcting and instructing Claude Tag**

Claude Tag is Claude working in a Slack workspace. These answers cover where to put a change that you want Claude to follow.

**I fixed a mistake by editing my message. Does Claude see it?**
Yes. Each time you edit a sent message, Claude gets a note showing the earlier text and the new text.

**Is the edit enough to make Claude act on the fix?**
It isn't a dependable way to do so, because an edit by itself never begins a new task. To be sure that a correction is picked up, write it as a fresh reply in the same thread.

**I'm bringing Claude into a long discussion. Do I have to paste the background?**
Claude reads the thread it is mentioned in, and a mid-thread `@Claude` passes along the root message and earlier replies.

**How do I make a preference last beyond one thread?**
Give Claude a standing instruction by telling it in the channel, as you would ask anyone on the team:

```text
@Claude remember for this channel: keep replies short, and always include a link to the source.
```

**Does that affect only my requests?**
No. The instruction is saved to channel memory, the things Claude remembers for that channel, and it applies to the threads of everyone in the channel.

**How can I check what has been saved?**
Ask Claude in that channel, "what do you remember about this channel?"